`getTickets` and `getTicketsMetrics` are the Zoho Desk tools used for the Customer Support section of the business-pulse skill in Anthropic's Small Business plugin, when Zoho Desk is connected. The skill calls `getTickets` with `status`, `priority` and `sortBy=recentThread`. It counts open tickets and flags by name any ticket unresolved for more than 48 hours and any with priority High. `getTickets` rejects an `include` parameter, so extra fields are requested with `fields` instead.